Two groups of Scribe customers can connect Scribe to Claude through the Claude marketplace. The first is customers on Optimize, and the second is customers on Capture (Enterprise Grid / Global). These are the groups for which the marketplace listing says Scribe MCP, the connection to Scribe guides and mapped workflows, is available.